Everything in the chatbot's reply was true, yet the automated grader failed it. Marta, a QA engineer at an edtech startup, suspects a bug.

The grader may be working as intended. In the Claude Cookbook's retrieval augmented generation (RAG) guide, published July 2, 2024, an LLM judge compared each generated answer with a reference answer. In the recorded run that judge was Claude 3.5 Sonnet, and it marked an answer incorrect when a critical piece of the reference was missing, even if the rest was accurate.

One answer correctly said that tool_use deltas carry partial JSON strings for the `input` field and that text deltas are simple text updates. It still received `<is_correct>false</is_correct>` because it never mentioned the possible delays between tool_use streaming events. Marta should read the judge's `<explanation>` to see which piece was left out.